# Which ID goes where in Claude Tag Bundle calls (Python SDK)

Two identifiers drive most Bundle work in the Claude Tag API, a beta available only to Claude Enterprise organizations. An ID starting with `capp_` names a Bundle, the set of access and optional instructions that Claude uses in Slack. An ID starting with `btgt_` names a Bundle target, meaning one attachment of that Bundle to a channel or workspace. The Bundle endpoints cover five actions: list, get, update, attach and detach.

**Updating instructions takes the Bundle ID alone.** It goes first, followed by replacement text that must follow the rules for Bundle instructions:

```python
client = anthropic.Anthropic()

bundle = client.beta.organization.claude_tag.bundles.update(
    "capp_011CZkZjLP1cWxj5EtMmdgbq",
    instructions="Look for an open issue before you file one.",
)
print(bundle.instructions)
```

The new text reaches only sessions that begin after this call.

**Detaching takes both IDs, and the target's ID leads.** The `btgt_` value is the positional argument, while the `capp_` value moves to the `bundle_id` keyword:

```python
deleted_target = client.beta.organization.claude_tag.bundles.targets.delete(
    "btgt_011CZkZpBv9yQd6wKhAr8MnU1CZkZwPd5fSj8tMxUr3ZcH",
    bundle_id="capp_011CZkZjLP1cWxj5EtMmdgbq",
)
print(deleted_target.bundle_target_id)
```

Get the target's ID beforehand by looking up where the Bundle is attached. The same lookup shows whether other attachments exist.

**The delete response repeats the target's ID.** Its `type` is `bundle_target_deleted`, and the fields `bundle_target_id` and `id` both hold the `btgt_` value that was deleted. Code that reads `id` from this response gets the target's ID, not the Bundle's.

Bundle changes also record events in the Claude Tag Activity Feed.